**When I'm mapping an instrument export to ASM, is there a simple way to decide where each field gets nested?**

Yes. The Field Classification Guide in the instrument-data-to-allotrope skill, part of the bio-research plugin in anthropics/knowledge-work-plugins, includes a quick reference for nesting decisions in the Allotrope Simple Model (ASM). You take a field and ask what it is about. It falls into one of four cases: the sample being measured, instrument settings, a measurement value, or a transfer operation type. Sample fields go in the `sample document`. Settings go in the `device control aggregate document`, or the `custom information document` if vendor-specific. Measurement values sit directly on the measurement document. Transfer types are dropped, and the operations are paired into a single measurement.